**`rbac_role_not_found`**

`rbac_role_not_found` is an error code of the Claude API's beta Get RBAC Role endpoint, and it comes with HTTP status 404. The code is delivered as the value of `error.details.error_code` in the response body. Get RBAC Role retrieves an RBAC (role-based access control) Role by ID through `GET /v1/organizations/rbac_roles/{rbac_role_id}`, as part of the RBAC Roles API that only Claude Enterprise organizations can use.